# Briefing: running the Sentry triage agent in production

The Sentry triage quickstart lives at `managed-agents/sentry` in the GitHub repository anthropics/claude-quickstarts. It is a scheduled Claude Managed Agent that ranks the last 24 hours of Sentry issues through Sentry's hosted MCP server and writes a one-page `TRIAGE_REPORT.md`. Its `skill.md` closes with production notes, and three of their points bear on leaving the schedule running unattended.

**Limit what the agent can change.** The grant is the set of permissions the user approves on Sentry's OAuth consent screen, and the notes advise keeping it read-only. Their reasoning concerns prompt injection, where text the agent reads, such as an issue title, carries instructions aimed at the agent. Under a read-only grant, such an injection can at worst read what the on-call engineer could. If **Triage Issues** were approved as well, the same injection could resolve or reassign issues.

**Arrange delivery yourself.** The finished report lands in the session's files. It does not arrive in anyone's inbox. To get it in front of people, the notes say to register a `session.status_idled` webhook, download the report, and post it to Slack.

**Watch the credential.** The Sentry token is stored as an `mcp_oauth` credential in a vault, and Anthropic refreshes it with the stored refresh token. That refresh can fail, for example when the grant is revoked. The notes recommend subscribing to `vault_credential.refresh_failed` on the same webhook that receives `session.status_idled`, so that the operator hears about a lapsed grant before the next morning's run fails.